**Does thinking stay on when a fallback credit retry continues a Claude response?**

*The refused request had `thinking` on and my retry matches it. I expected the fallback model to think before carrying on, but it went straight to text. Did I break something?*

Probably not. In the Claude API's fallback credit beta, a retry can send back the partial output of a refused response so that a fallback model continues it. Whether thinking stays on for that continuation depends on how the partial output ended.

If it ended with a server tool result or an MCP tool result, thinking stays on. In every other case, the model picks up the text directly. A partial output whose last block is `text`, for instance, is resumed directly.